Plugins installed in Cowork are saved to your account, not only to Cowork. A plugin is a package of additions such as skills (reusable workflow instructions) and connectors (MCP servers that reach an external service). Because the install is tied to the account, the plugin's skills and connectors are also available in chat and in Claude Code.